**`--bedrock-base-url` in the `ant` CLI**

`--bedrock-base-url` (environment variable `ANTHROPIC_BEDROCK_BASE_URL`) sends the Amazon Bedrock requests of `ant`, the official Claude Platform CLI, to another URL. It replaces both default URLs: `https://bedrock.{region}.amazonaws.com/anthropic`, used by the `beta:bedrock:*` commands, and `https://bedrock-runtime.{region}.amazonaws.com`, used by the other commands. The CLI uses the value exactly as given, so include the `/anthropic` path if the `beta:bedrock:*` commands need it at that URL.